**Change request with reviewer comments: three edits to our Claude federation issuers**

*Scope.* The request covers federation issuers in Workload Identity Federation (WIF), the records that register OIDC identity providers with our Claude Platform organization. The edits would run through the Admin API with an `org:admin` OAuth token.

**Edit 1: add a GitHub Actions issuer to the code repository.**

```python
issuer = client.organization.federation.issuers.create(
    name="github-actions",
    issuer_url="https://token.actions.githubusercontent.com",
    jwks={"type": "discovery"},
)
```

*Reviewer:* The URL and the `discovery` setting are correct for GitHub Actions. However, we set up GitHub Actions earlier in the Console's **Connect workload** wizard. List the issuers through the API and import the existing one into our infrastructure-as-code state. Do the same for wizard-made service accounts and rules. The create call should not run here.

**Edit 2: register the build cluster's provider with `discovery`.**

*Reviewer:* Change the type. `discovery` fits a provider that serves `/.well-known/openid-configuration` at its issuer URL. This provider is not reachable from the public internet, so upload its key set with `{"type": "inline", "keys": [...]}`. The remaining option, `{"type": "explicit_url", "url": "..."}`, is for pointing at a JWKS endpoint directly.

**Edit 3: update two existing issuers.**

*Reviewer:* Reads use `GET` and updates use `POST` on `/v1/organizations/federation_issuers/{issuer_id}`. The first issuer backs only rules scoped to `workspace:developer` and `workspace:inference`, so the issuer restriction does not block that update. The second backs our `org:admin` automation rule. An OAuth caller cannot update an issuer once any rule it backs has an `oauth_scope` outside those two values, so drop that update from the script.

*Outcome.* Edit 1 becomes an import, edit 2 uses `inline`, and edit 3 shrinks to one issuer.